Turning an ordinary message request into one that uses a pre-release Claude API feature takes two edits in the Anthropic TypeScript SDK. First, route the call through the client property that exposes most beta API features, so that it reads `client.beta.messages.create()`. Second, add the feature's beta header, here the one for context editing, to the field called `betas`.

```typescript
const client = new Anthropic();
const reply = await client.beta.messages.create({
  betas: ["context-management-2025-06-27"],
  max_tokens: 1024,
  messages: [{ role: "user", content: "Explain recursion briefly." }],
  model: "claude-opus-5-6"
});
```